**`bundles.targets.list` in the Python SDK**

`client.beta.organization.claude_tag.bundles.targets.list` takes a Claude Tag Bundle's `capp_` ID and returns its targets, the Slack channels and workspaces where that named set of access is attached. It is part of the Claude Tag API (beta, Claude Enterprise only). Responses are paginated, with `data` and `next_page` fields, and iterating over the result fetches further pages automatically.

```python
import anthropic

client = anthropic.Anthropic()

targets = client.beta.organization.claude_tag.bundles.targets.list(
    "capp_011CZkZjLP1cWxj5EtMmdgbq"
)

for target in targets:
    print(f"{target.id}: {target.type}")
```